`uploaded`, the variable holding the result of `client.files.upload`, runs through every stage of a complete Claude Files API script in Python. The script creates a client with `anthropic.Anthropic()`, uploads the PDF, passes `uploaded.id` as the `file_id` in its message requests, and hands the same ID to `client.files.delete` for cleanup.

```python
import anthropic

client = anthropic.Anthropic()

uploaded = client.files.upload(
    file=("contract.pdf", open("contract.pdf", "rb"), "application/pdf"),
)

response = client.messages.create(
    model="claude-opus-5-6",
    max_tokens=16000,
    messages=[{"role": "user", "content": [
        {"type": "text", "text": "What are the key terms and conditions?"},
        {"type": "document", "source": {"type": "file", "file_id": uploaded.id}},
    ]}],
)

client.files.delete(uploaded.id)
```

It needs SDK 0.124.0 or later and no beta header.